**Slightly panicked:** I stepped away during the Helm deploy of our old self-hosted Claude Managed Agents server. It failed and the migration log is gone. And how do I tell that I'm reading the correct log anyway?

**Answer:** A failed migration's log disappears, so repeat the server chart's `helm upgrade` and read the log while Helm waits, with `$server` set to the server Deployment's name:

```bash
kubectl -n cma-server logs job/$server-migrate
```

Look at the number after `binary:`. The right log shows the old release's number there. Seeing the new release's number means you run the `kubectl logs` command again. If the right log contains `cannot downgrade`, wait for Helm to fail and restore a database backup.